**Linux SSH hosts covered by the Claude Desktop on 3P offline installer**

The offline installer for Claude Desktop on third-party (3P) includes both programs that an SSH remote session puts on a Linux host: the remote server and the Claude Code engine. They are included for two processor architectures, x64 and arm64, and for Linux systems that use either glibc or musl. Claude Desktop uploads them to the host over the SSH connection. For macOS and Windows hosts, the installer includes neither program.